**Claude Code permission modes and `defaultMode`**

Permission modes in Claude Code control how the tool calls that Claude makes get approved. There are six of them: `default`, `acceptEdits`, `plan`, `auto`, `dontAsk`, and `bypassPermissions`. Each one takes a different approach to approval, from prompting before most edits in `default` to skipping permission prompts in `bypassPermissions`. The `defaultMode` setting, placed in a Claude Code settings file, changes which permission mode new sessions use by default.